**Q: A colleague told me renderVideo() is on its way out in Zoom's Video SDK for Web and that I should be using something else. Is that accurate?**

Your colleague is correct. According to the Zoom plugin's video-sdk/web skill in Anthropic's knowledge-work-plugins repository, which is based on Zoom Video SDK for Web v2.3.x, `renderVideo()` is deprecated and `attachVideo()` is the method to use instead.

When you switch, note what `attachVideo()` gives back: it returns a VideoPlayer element, and your app then appends that element to the DOM so the video appears on the page. The skill's wording is "Use attachVideo() NOT renderVideo()", and it points to `examples/video-rendering.md` for the `attachVideo()` patterns.